# Decision guide: which layer owns a check in a commerce-agents build

The commerce-trust-safety skill in the anthropics/commerce-agents repository divides responsibility among the agent code, the server session, the backend and the host. The questions below show where the reference shopping and merchant agents put each check.

**Who is making the request?** The server decides. `SessionStore.start` in `examples/demo_common/sessions.py` binds the authenticated principal (the identity the session acts for) to an unguessable session id, and routes read it back through `session_dependency`. Do not add a request field or tool argument naming a user, merchant or operator, because the reference agents have none. The reference MCP servers take the principal from their environment, and a production server takes it from its request.

**Does the principal own this order, ticket or listing?** The backend checks against its own store. Provenance, meaning that the session has read an id, does not make the record the principal's.

**Has the step this call depends on already happened?** That is also the backend's check, since provenance does not make a record ready.

**Is the cart too large?** Two layers answer. `gated_add_to_cart` in `shopping_agent/gates.py` applies `max_quantity_per_item` to the line after the write and `max_cart_lines` to the cart, holding a session lock. The lock covers one process only, which is why the `StorefrontBackend` cart methods repeat the enforcement.

**Is the item eligible, in stock and priced correctly?** Eligibility, pricing and inventory belong to the backend in both roles.

**Who takes payment?** The host completes checkout. Neither interface charges or places an order, `checkout` only renders the cart, and post-purchase care is limited to reads, without cancel or refund tools.